**Something overflows at one odd screen width and I can't find the rule responsible. How do people track this down?**

The usual method, described in Anthropic's article "Build responsive web layouts", is to open the browser dev tools, switch to responsive design mode and drag the viewport width until the exact pixel of failure shows up. Developers then inspect elements, examine computed styles and trace how parent container constraints affect child elements. There may be no single rule to blame. The article notes that an overflow at 843px might come from the interplay of parent container widths, child element padding and font-size calculations that only surface in combination. Each fix then has to be re-tested across multiple viewport widths to confirm that it introduces no new issues.